**I remember Claude Code's ultrareview trying to review my whole repo when I had a bare detached HEAD. Doesn't it still work that way?**

That was the behavior before Claude Code v2.1.221, and it didn't succeed. On a checkout with commits but no branches (detached HEAD only), those versions attempted to review every tracked file, and the upload failed.

From v2.1.221, `/code-review ultra` and `claude ultrareview` refuse before the cloud session starts, reporting `Your checkout has no branches (detached HEAD only), which cloud review can't bundle`. Claude Code uploads the repository as a git bundle, which needs a branch or another ref. Run `git checkout -b <name>` to create a branch, then start the review again.